**Tabular review in Claude for legal teams**

Tabular review is one of Claude's legal artifacts, the ready-made templates that Anthropic offers for legal work. The user attaches a set of agreements, and Claude lays them out with one row per agreement and questions worth asking across the top. Each answer links to the exact passage it came from, and risky answers are flagged. Adding a new column asks a further question about every agreement in the set.